**Q: I've practiced law for years and AI research tools are everywhere now. Why would a Code w/ Claude session single out patent law? Surely it's the same story as any other legal research.**

The session's description argues otherwise. "Where code meets court: AI at the legal-technical frontier," held at Code w/ Claude 2026, starts from two separate benefits: AI saves lawyers countless hours on research, and AI helps developers reason through complex technical systems. Its claim is that patent law is "unique in demanding both simultaneously." Patent work means researching across millions of documents while also comprehending the technical intricacies of novel inventions. On that argument, research at scale is only half of the job, and understanding the invention is the other half.